"What placeholders are left in this plugin?" is the question to ask Claude when you want to see which parts of a customized plugin are still generic. Ask it in another customize session, which you start by opening your plugins, selecting the plugin, and choosing Edit with Claude. The question is useful because skills in Anthropic's pre-built plugins begin as generic templates, and a first customization pass doesn't need to cover everything.